**`GOOGLE_CLOUD_PROJECT` and the fallbacks around it**

`GOOGLE_CLOUD_PROJECT` is the second variable that the beta SDK client for Claude Models on Google Cloud (Anthropic managed) consults for a project ID, after `ANTHROPIC_GOOGLE_CLOUD_PROJECT`. With both unset, the client takes the project reported by Application Default Credentials, which works only when the credential type carries one. The base URL has a shorter chain: `ANTHROPIC_GOOGLE_CLOUD_BASE_URL` if present, and otherwise a URL derived from the project, location and workspace ID. Values passed when creating the client outrank all of these variables.